# How to add an email domain in Claude for Government

Claude for Government sends each user to a tenant according to the domain of their email address, so members can sign in only after the tenant has at least one verified domain. Any domain that Anthropic registered for your agency during onboarding is verified already. A tenant administrator adds others on the Identity and access page.

**Before you start:** verify the domain of your own email address first, because you can otherwise lose access. If your agency doesn't own that domain, contact your Anthropic representative before verifying any domain at all.

1. Type the domain into the **Claim a domain** field and click **Claim**.
2. Copy the DNS TXT record that appears and publish it on that domain.
3. When the record is live, click **Verify now**. The domain becomes active.
4. If the first attempt fails, try again shortly. DNS changes need time to propagate.
5. Leave the TXT record published for as long as your agency uses Claude for Government.

**Check for subdomains.** Each subdomain counts as its own domain. Verifying `example.gov` does nothing for people whose addresses end in `sub.example.gov`, so covering them means verifying `sub.example.gov` as well.

**Undoing a claim.** What you can do depends on how far the domain has progressed. A claim that is still unverified can be dropped by clicking **Withdraw** beside it. After verification, removal goes through Anthropic, so contact Anthropic to take the domain off the tenant.